# Code review: prompt cache variables in a Claude Code shell setup

A teammate proposed these lines for two separate goals: a short debugging run with caching off for Sonnet 5, and longer-lived caches in daily work. Their default Sonnet is Sonnet 5.6.

```bash
# debugging run
export DISABLE_PROMPT_CACHING_SONNET=1

# daily work
export CLAUDE_CODE_PROMPT_CACHE_TTL=1h
```

**Comment 1: the debugging line misses its target.** The Sonnet and Opus variables apply only to your default version of each model. With Sonnet 5.6 as the default, this line leaves caching on for Sonnet 5. Reaching another version takes `DISABLE_PROMPT_CACHING`, which covers all models. The narrower options are `DISABLE_PROMPT_CACHING_HAIKU`, `DISABLE_PROMPT_CACHING_SONNET`, and `DISABLE_PROMPT_CACHING_OPUS` for the respective default models, and `DISABLE_PROMPT_CACHING_FABLE` for Fable only. Each is activated with the value `1`.

**Comment 2: the TTL line fits the reported problem.** TTL is the cache lifetime. You mentioned that in the VS Code extension the prompt cache clock often shows no minutes when you return. That happens after the countdown runs out, and also right after compaction, until the next response arrives. After a finished countdown the cache has likely expired and the next response can be slower and more expensive. Choosing the TTL yourself addresses a five-minute lifetime that keeps lapsing between messages.

**Comment 3: subagents are not covered.** They sit outside the main-conversation bucket and keep a five-minute TTL, even on a Claude subscription, until you pick a longer one for them.

```bash
# debugging run only
export DISABLE_PROMPT_CACHING=1

# daily work (Claude Code v2.1.242 or later)
export CLAUDE_CODE_PROMPT_CACHE_TTL=1h
export CLAUDE_CODE_SUBAGENT_PROMPT_CACHE_TTL=1h
```